# Parity between Claude Platform on AWS and the first-party Claude API

Claude Platform on AWS is accessed through an AWS account, yet Anthropic operates it, just as Anthropic operates the first-party Claude API. The two platforms match at four levels.

At the level of a single request, the endpoints are the same. A developer moving code across changes the base URL, changes how requests authenticate and adds `anthropic-workspace-id`, a header that identifies the workspace a request targets.

At the level of features, the shared operator means that most new capabilities and beta headers become available without a separate integration step. A beta feature is switched on for a request with the standard `anthropic-beta` header. Parity has exceptions, which are the platform's documented feature limitations.

At the level of model capacity, context windows are identical. A limit learned for a model on the first-party API holds for that model on Claude Platform on AWS.

At the level of time, the platforms share both ends of a model's life. A new model typically launches on both on the same day. Deprecation and retirement follow the first-party lifecycle schedule, so a team using both platforms tracks one calendar. Claude Opus 4.5 (`claude-opus-4-5`) shows the later stage: it is offered on Claude Platform on AWS and is deprecated. A project that depends on it can ask Claude Code to make the move to a newer model:

```text
/claude-api migrate this project to the latest Claude Opus model
```